**Q: I'm new to the computer-use-best-practices quickstart. I assume its file-editing tool works only in a scratch folder for the run, and that bash and python see the same files. Is that right?**

That's correct. In this demo from the anthropics/claude-quickstarts repository, the `enable_editor_tool` setting, which is `true` by default, adds a tool called `editor`. It supports four operations: view, create, str_replace and insert. The tool is confined to the per-run scratch directory, and the bash and python tools share that same workspace. The setting has a second effect that is easy to miss: it also adds the TODO.md guidance to the system prompt. Like the other fields on the `Config` dataclass in `constants.py`, it can be overridden through a TOML file or an environment variable of the form `CU_<FIELD_NAME>=value`.